Effort controls two things at once in Claude's adaptive thinking, the Claude Platform feature where Claude determines per request whether to think and for how long: the frequency of thinking and its depth. Because it is the main control, it is the setting to pick before any other steering. The available levels are `low`, `medium`, `high`, `xhigh` and `max`. Whichever one a request uses, the response can still arrive with no thinking block.